**Troubleshooting: finding the terms for a Claude Pro subscription bought through an app**

*Situation.* You subscribed to Claude Pro through an app, and you want to know what Anthropic's terms say about paying for that subscription or managing it.

*Which document applies.* Claude Pro is a subscription to one of Anthropic's consumer services, so it falls under Anthropic's Consumer Terms of Service. That is the document to open.

*What changed and when.* An update to the Consumer Terms of Service became effective on May 1, 2024. It addressed this exact case: it clarified how a person who purchased a consumer subscription via an app can pay for it and manage it. Wording that you remember from before that date may lack the clarification.

*A common mistake.* Anthropic published a support article titled "Consumer Terms of Service Updates" about the May 1, 2024 changes, and a reader can mistake it for the terms themselves. The article describes the update only at a high level. It says what topic was clarified, and it leaves the actual provisions to the updated Consumer Terms of Service.

*Steps.*

1. Confirm that you purchased your Claude Pro subscription via an app, because the May 1, 2024 clarification was described for purchases made that way.
2. Use the support article for orientation on the date and topic of the change.
3. Read the updated Consumer Terms of Service in full, as Anthropic encourages users to do, and look there for the language on payment and subscription management.